Midway through an afternoon in the terminal, Rafael remembers that the refactor Claude is doing on his company's build server should also update the changelog. He is a library maintainer at a robotics firm and would rather not switch to a browser for one sentence.

The refactor is a Claude Code cloud session running on a self-hosted environment, the public beta for Team and Enterprise plans that executes sessions on infrastructure the organization operates. The `claude` CLI can reach a running session directly: `-p` carries the text and `--cloud` names the target session.

```bash
claude -p "also update the changelog" --cloud <session-id>
```

The command posts one message to the session. Rafael must be logged in with `claude auth login` on the machine where he runs it, and he can read Claude's reply at claude.ai/code.